Does the candidate supplier hold the required registration, and does an export authorization cover the disclosure? That is usually the question left open when restricted technical data turns up while a quote package is being prepared. Claude is instructed to spell out the question, identify the restricted item along with its location, and mark the matter as blocking. The procedure is part of the `supplier-quote-request` skill in the Claude for Manufacturing plugin.